**What happens if I give the wrong region for my bucket?**

*I was about to paste `us-east-1` from an example when registering our S3 bucket, but it may live elsewhere. Does it matter?*

It does: activating the bucket fails when the bucket isn't in the region you registered. In the Admin API for customer-owned storage, part of the Enterprise Frontier Safeguards beta, the `region` field in `provider_config` has two requirements for Amazon S3. It must be the AWS region that your bucket is in, and it must be among the regions Anthropic supports. Confirm both before sending the request that creates the External Storage, Anthropic's record of your bucket.